**Q: Does the MuleSoft MCP server only deal with APIs?**

No, APIs are one of four kinds of asset it covers. According to MuleSoft's listing in the Claude marketplace, the MuleSoft MCP (Model Context Protocol) server provides governed access to an organization's entire IT landscape, which the listing spells out as APIs, agents, MCP servers and large language models (LLMs). The stated purpose of that access is "to accelerate production ready AI, at scale." The same four categories appear again when the listing sums up the server as a way to scan, discover, govern and manage a whole API, agent, MCP and LLM ecosystem.